**Q: I've stored the numeric ID for each Zoom meeting. That one number works for every meeting-related REST call, correct?**

Not for all of them. The REST API preflight runbook in the partner-built Zoom plugin (Anthropic's knowledge-work-plugins repository) tells you to distinguish two identifiers. The numeric Meeting ID is used for many standard meeting operations. The Meeting UUID is used for some past-instance, recording and report operations.

UUIDs also need attention when they go into a URL. If an endpoint's docs mention a UUID and your value contains `/` or `+`, the runbook says to encode it carefully, applying the required URL encoding and double-encoding the UUID where needed.